**Webhooks and workflow run events**

Webhooks are not triggered by run events, the `workflow_run.*` events that report on a workflow run (an execution of an agent-written program) in Claude Managed Agents (beta). Two other channels deliver them. One is the session's event stream, which is the primary thread's stream. The other is listing the session's events. Status events from the threads in which the run's agents work arrive on that same session stream.